Matching the start of a Claude Managed Agents deployment run to its outcome takes one shared identifier. The webhook announcing the start and the webhook announcing success or failure both carry the same `data.deployment_run_id`. The three types involved are `deployment_run.started`, `deployment_run.succeeded` and `deployment_run.failed`. A run log built from them will list only runs launched by the schedule, because manual runs produce no `deployment_run.*` events. Match on the ID and not on arrival order, which is not guaranteed.